The team behind a veterinary triage chatbot wants to know what happens to earlier reasoning when a conversation escalates from Claude Sonnet 5.5 to Claude Opus 5.5. Their harness sometimes trims the pet owner's first message to save tokens.

With preserved thinking, replayed `thinking` blocks go through a prefix check that confirms the conversation before each block is unchanged. An observation on 2026-10-14 covered this exact move. A Claude Sonnet 5.5 block, or a Claude Haiku 5.5 block, replayed to Claude Opus 5.5 gave two results:

- On an unchanged history, there were no findings (`[]`).
- After an edit to the first user message, the block was dropped with `prefix_binding_mismatch`.

The escalation alone kept the reasoning; the edit lost it. To carry the smaller model's reasoning into the Claude Opus 5.5 turn, the chatbot should stop trimming that first message.